**DNS login with a local ECDSA P-384 key**

Publishers who generated an ECDSA P-384 pair in `key.pem`, a path that also works on the LibreSSL that macOS ships, log in to the official MCP Registry (preview) in two steps once their apex TXT record has propagated. First they extract the private key with `openssl ec`. Then they call `mcp-publisher login dns` and name the key type. An Ed25519 login omits that option, while a P-384 login includes `--algorithm ecdsap384`.

```bash
PRIVATE_KEY="$(openssl ec -in key.pem -noout -text | grep -A4 "priv:" | tail -n +2 | tr -d ' :\n')"
mcp-publisher login dns --algorithm ecdsap384 --domain "${MY_DOMAIN}" --private-key "${PRIVATE_KEY}"
```